A freelancer looks after chatbots for four ski resorts, inherited in Go, Java, PHP and Ruby. Each bot has a tool that returns long trail guides, and she keeps pasting the caching line from one codebase into another, where it doesn't fit.

All four bots use the Claude SDK tool runner (beta), which executes tools when Claude calls them. To enable prompt caching on a tool result, each language writes the ephemeral `cache_control` marker its own way:

| SDK | Marker | Where it goes |
|---|---|---|
| Go | `anthropic.NewBetaCacheControlEphemeralParam()` | inner text block the handler returns |
| Java | `BetaCacheControlEphemeral.builder().build()` | inner text block the function returns |
| PHP | `'cache_control' => ['type' => 'ephemeral']` | a `tool_result` array you build and push |
| Ruby | `block[:cache_control] = {type: "ephemeral"}` | the `tool_result` block the runner appended |

The placement differs because the Go and Java runners cannot currently set the field on the outer `tool_result` block.